# Briefing: The guideline-generation Skill

**What it is.** The guideline-generation skill belongs to Brand Voice, a plugin for Claude Cowork built by the partner Tribe AI and published in the GitHub repository anthropics/knowledge-work-plugins. Its job is to convert brand materials into LLM-ready voice guidelines that are structured and enforceable, with confidence scoring and open questions attached.

**When it applies.** The skill's description lists requests that should trigger it, among them:

- "generate brand guidelines"
- "create a style guide"
- "extract brand voice"
- "create guidelines from calls"
- "analyze my sales calls for brand voice"

It is also meant to activate when someone uploads brand documents, transcripts or meeting recordings for brand analysis, or has a discovery report and wants it converted into actionable guidelines.

**What it takes in.** Four inputs are accepted, alone or mixed. The first is a discovery report, produced by the plugin's discover-brand skill. The second is brand documents in PDF, PPTX, DOCX, MD or TXT format, which may be uploaded or come from connected platforms. The third is conversation transcripts from Gong, Granola, manual uploads or Notion meeting notes. The fourth is whatever the user says directly about brand voice and values.

**What the user sees.** When presenting the guidelines, Claude is instructed to summarize the key findings. That summary gives the number of sections generated and how confidence breaks down across them, names the strongest voice attribute and the most effective message, and counts the open questions when there are any.